**Leftover folders in the Claude Code plugin cache after a failed install**

When a plugin install fails, Claude Code may leave set-aside folders inside its plugin cache. Manual cleanup is unnecessary, since installing that version again later removes them, and so does a plugin cache cleanup. The failure message tells you which folders these are by listing them under the label `Left on disk`.